`ownedSession()`, defined in `lib/owned-session.ts`, is the gate that every session-touching route passes through in the assistant-ui × Claude Managed Agents quickstart. It applies five conditions to a session ID: the value must look like an ID, resolve, belong to the quickstart's agent, carry the metadata tag and not be archived. The file download route adds a second check, that the requested file belongs to that session. The quickstart's setup guide tells anyone forking the project to keep both checks in the path of anything that takes an ID from a client.